**Q: Participants in our trial may keep taking certain other medicines. Beyond recording them, what does the NIH-FDA clinical trial protocol template expect us to address?**

Two further points belong in Section 6.5, "Concomitant Therapy," which deals with permitted medications and treatments other than the study intervention. First, describe how the allowed concomitant therapy might affect the outcome. The template's examples are a drug-drug interaction and direct effects on the study endpoints. Second, describe how the independent effects of the concomitant interventions and the study intervention could be ascertained. The template, a suggested format for Phase 2 and 3 trials, is included with the clinical-trial-protocol skill in Anthropic's anthropics/healthcare GitHub repository.